**`EADDRINUSE` during a second terminal OAuth flow**

An `EADDRINUSE` failure while authorizing a server in the MCP Inspector TUI (the terminal Inspector) is what happens when another TUI OAuth flow already occupies the callback port, which has room for a single flow. Two fixes exist. One is to assign every instance its own fixed port. The other, suitable when the authorization server registers redirect URIs dynamically, lets the operating system choose an ephemeral port through `http://127.0.0.1:0/oauth/callback`. Either value is supplied with the `--callback-url` flag or this variable:

```bash
MCP_OAUTH_CALLBACK_URL=http://127.0.0.1:0/oauth/callback mcp-inspector --tui --catalog mcp.json
```